**What lowering `output_config.effort` changes**

`output_config.effort` scales how much a Claude model thinks and how deep its tool calling goes, while the model itself stays the same. That makes it the setting to sweep, meaning to test at several levels against an eval, before any change of model is considered for cost reasons. Not every Claude model exposes an effort parameter, so support for the target model has to be confirmed first on the Effort documentation page.